A reconciliation specialist wants to see what an existing TRES Finance rollup rule has already produced, and to cite blockchain hashes as evidence. He spots a field called `typeId` and assumes it serves both purposes.

The tres-rollup-review skill in the TRES Finance plugin for Claude Code warns against that. `typeId` is not a rule filter. The `type_id` value is the rollup rule's id only when paired with the rollup types, and on other types it means something else entirely. To inspect a rule's output, he must send both filters together and never `typeId` alone:

```graphql
type_In: ["rollup","rollup_fee"], typeId: "<rule_id>"
```

For evidence, the on-chain hash is `tx.identifier`, never `typeId`. It is obtained with the sub-select `tx { identifier }`. For examples, the skill also pulls `amount`, `sender { identifier }`, `recipient { identifier }` and `asset { symbol key }`.